A freelance web developer named Tomás works in quick bursts with Claude Code, and he has avoided automated security checks because he expects to wait for them after every message. His habit is to ask for a vulnerability pass on Fridays, long after the code was written.

The security-guidance plugin for Claude Code replaces that habit without slowing the answer. Its end-of-turn review examines the changes from each round of his message and Claude's reply, and it runs in the background, so the reply is not delayed. When the review finds a problem, Claude is re-prompted with the findings and addresses them as a follow-up. Tomás sees both the finding and Claude's resolution in the same session. Once installed, the plugin runs automatically. This review needs a git repository and spends model usage like any other Claude request.